**A rejected request on Claude Mythos 5.1**

A Go service removes a tool midway through a Claude Mythos 5.1 conversation, resends the earlier thinking blocks, and receives a 400 error. The blocks failed the prefix check, which compares `system`, `tools`, and earlier messages with their state when each block was produced. Claude Fable 5.2, Claude Mythos 5.2, Claude Opus 5.6, and Claude Sonnet 5.6 reject such a request too when no behavior is chosen; batch items are an exception. Choosing a behavior takes the beta setting `prefix_mismatch_behavior`, written `PrefixMismatchBehavior` in Go and C#, and `prefixMismatchBehavior` in Java and PHP.